A bookkeeper at a small landscaping firm wonders whether there is a way to hand Claude a fixed procedure for a recurring job, such as the month-end report, so that it knows how that particular task is done. She has heard that such a thing exists but pictures something technical and hard to set up. Anthropic's "The Complete Guide to Building Skills for Claude" gives the name and the shape: it is called a skill, and the guide defines a skill as a set of instructions, packaged as a simple folder, that teaches Claude how to handle specific tasks or workflows. For her, that means the month-end procedure would be written out as instructions and placed in a folder, and that folder would be the skill that teaches Claude the workflow.